**How to get a workstation ready for Claude Models on Google Cloud (Google managed), using Python**

Claude Models on Google Cloud (Google managed) is the offering that Google operates as part of Google Cloud's Agent Platform. These steps prepare a local development machine for it.

1. Open Google Cloud's "Anthropic Claude models on Agent Platform" page: https://docs.cloud.google.com/gemini-enterprise-agent-platform/models/partner-models/claude. It has the setup steps for a project that can use Agent Platform. The same page shows which Claude models each region offers and when each model retires, so check your intended model and region while you are there.

2. Give the identity that makes the calls an IAM role with the `aiplatform.endpoints.predict` permission. Agent Platform User (`roles/aiplatform.user`) is one such role.

3. Install the gcloud CLI. The SDK client uses Application Default Credentials, and you might need this command to set them up:

```bash
gcloud auth application-default login
```

4. Install the Python package that provides the client:

```bash
pip install -U "anthropic[vertex]"
```

5. Create the client with your project ID in place of `MY_PROJECT_ID`. This version uses the global endpoint:

```python
from anthropic import AnthropicVertex

project_id = "MY_PROJECT_ID"
region = "global"

client = AnthropicVertex(project_id=project_id, region=region)
```

Before you change `region` to another value, return to the Google Cloud page from step 1 and confirm that the region offers your model.

Claude Opus 5.6 has one more requirement. The project needs data sharing turned on, or zero data retention approved for that model; otherwise requests return a 403 error. Data sharing gives Anthropic access to your prompts to Claude Opus 5.6 and its responses.